**Q: How does the Message Batches API handle stale thinking blocks if I set nothing special?**

It never fails the item on this check. Preserved thinking (on models such as Claude Fable 5.1 and Claude Opus 5.5) treats a `thinking` block as invalid once the system prompt, tools or messages before it change. While the `drop_block`/`error` enforcement field is unset on a batch item, the failing blocks are dropped or, on some models, can be let through. No diagnosis header, the header that names the cause of a break, is sent either. A batch of edited conversations can therefore finish with every item succeeding while reasoning was discarded. To make items fail on the check, set `"error"` explicitly.